**Community Funding NZ: what's the price, and do I need an account?**

It costs nothing and needs no account. All Too Human, which makes Community Funding NZ, puts it in one sentence on the plugin's Claude marketplace listing: "There is no login and no cost." A community group therefore has no fee to pay and no sign-in to set up for the plugin before its AI can search the database, which holds more than 380 New Zealand community grant funders and is itself described as free.